Claude Mythos Preview is a model that Anthropic says can match or surpass even elite human experts at both finding and exploiting software vulnerabilities. Before the Claude Security public beta, Anthropic made it available to a number of partners as part of Project Glasswing. Claude Security takes Anthropic's cybersecurity efforts beyond Glasswing to a much wider set of organizations. It uses Claude Opus 4.7, which Anthropic called its most powerful generally available model at that launch.